Security auditors in Claude Enterprise get a scope that changes nothing and stops short of spending and usage data. It can't call the analytics APIs or the Spend Limits API, whose reads belong to `read:analytics` and `read:spend_limits`. What it does reach on an Enterprise Admin API key are the reads for user management, the Compliance API, and plugins, plus the beta reads for connectors and the IP allowlist. This read-only scope is `read:org_audit`.